**Why a developer's own telemetry endpoint stops working**

A developer points Claude Code at a personal collector with a local endpoint setting, yet the data goes to the Claude apps gateway. Two rules produce this. Gateway-pushed telemetry variables sit at the managed tier and win over local values of the same variables. Separately, a locally configured endpoint is disregarded whenever OTLP/HTTP export is enabled, even if the gateway pushed nothing. The exception is a gateway policy that names the organization's collector as the endpoint. Both rules hold for developers signed in to the gateway through `/login`.